To see how a file was labeled after a user has uploaded it to Claude, a team can look at the IDs of Microsoft Purview sensitivity labels read from that file. The supported types are Word, Excel, PowerPoint, and PDF, and coverage doesn't extend to every label or every upload. Where available, the IDs can appear on the upload event in the Activity Feed of Claude's Compliance API.